**Q: Could someone with cluster access dig out the Tunnels API key we used for our Claude Enterprise MCP tunnel's Helm install?**

It's recoverable from the cluster, yes. Helm records the key in its release history Secrets, and it stays recoverable there until it's revoked. For that reason, have the key revoked before you begin migrating off the research preview, and repeat the revocation after each later use of such a key.

Ask an Owner to do it, which means someone with the Owner or Primary Owner role. That person goes to **Organization settings > Tunnels** in claude.ai and clicks **Manage keys** under **Tunnels API**.